Analysts at a consulting firm use an in-house tool that drafts long client reports with Claude Fable 5.2 (`claude-fable-5-2`). They like the quality but often sit waiting for text to arrive minutes before a meeting. The developer has considered moving to a different model just for speed, though the firm would happily pay more to stay on this one.

Fast mode matches that preference. It delivers faster output from Claude Fable 5.2 itself, so the report tool keeps the same model. It applies to Messages API requests, and it is billed at premium pricing. For reference, the base price of Claude Fable 5.2 is $8 per million input tokens and $40 per million output tokens.

Because the extra speed costs more, the developer can use fast mode on the Messages API calls where an analyst is waiting, and leave unhurried overnight drafts without it.